A junior developer is asked to make a university's long student handbook answerable through Claude on Amazon Bedrock. He has been told to send only the parts that matter, and he wants to know what to build and in which order.

He is describing a Retrieval Augmented Generation (RAG) pipeline, which has four steps:

1. Split the document into smaller pieces, called chunks, such as housing, tuition and exams.
2. When a user asks a question, analyze what they are looking for.
3. Find the chunks most relevant to that question.
4. Include only those chunks in the prompt to Claude.

The first step is preprocessing done on the document, and the other three follow from each question. A student who asks about retaking a test gets an answer built from the exam chunk.